**Q: I want to follow three separate Claude Code tasks from my phone. Can one running `claude` instance expose all three through Remote Control?**

Only in server mode. Remote Control, the Claude Code feature that lets claude.ai/code or the Claude mobile app drive a session running on your own machine, allows one remote session at a time for each Claude Code instance outside of server mode. An ordinary interactive process therefore gives your phone one session, not three.

To get multiple concurrent remote sessions out of a single process, start the server:

```bash
claude remote-control
```

The sessions still execute locally, so the computer has to stay on and that process has to keep running while you work from the phone.